Helm finished without errors at a veterinary clinic chain, and the engineer who deployed the Claude Enterprise MCP tunnel wants to know whether the pods that front the appointment-booking server have reached Anthropic. Two commands against the `mcp-tunnel` namespace answer that. The first lists the gateway pods. The second searches the log of the `tunnel-client` container for the two phrases that matter:

```bash
kubectl -n mcp-tunnel get pods -l app.kubernetes.io/component=gateway
kubectl -n mcp-tunnel logs -l app.kubernetes.io/component=gateway -c tunnel-client --prefix --tail=-1 |
  grep -E "relay authenticated|at capacity"
```

The engineer hopes to see `relay authenticated`, the sign that Anthropic accepted the connect token, and no `at capacity` line. These commands check the connection only. The tunnel domain and the certificate remain unproven until a tool call through a connector succeeds.